**Got an agent and an environment already. Python code to run it weekly on Claude Managed Agents?**

Create a scheduled deployment, a beta feature that starts agent sessions on a cron schedule. With the Python SDK, where `client` is your API client and `agent` and `environment` are your existing objects:

```python
deployment = client.beta.deployments.create(
    name="Weekly compliance scan",
    agent=agent.id,
    environment_id=environment.id,
    initial_events=[
        {
            "type": "user.message",
            "content": [{"type": "text", "text": "Run the weekly compliance scan."}],
        },
    ],
    schedule={
        "type": "cron",
        "expression": "0 20 * * 5",
        "timezone": "America/New_York",
    },
)
```

Note the argument names: the agent's ID goes in `agent`, while the environment's goes in `environment_id`. The message in `initial_events` starts each session's work. The expression `0 20 * * 5` means Fridays at 8:00 PM in the given timezone.